A team that wants to sign its Claude requests with SigV4, decide who may call the service through AWS IAM, and pay through AWS Marketplace has an offering built around those three things. The authentication, access control and billing run on AWS infrastructure, while Anthropic itself runs the Claude Developer Platform service behind them. This Anthropic-operated offering is named Claude Platform on AWS.